For a report of sign-in and sign-out activity, the Zoom Meetings API provides `GET /report/activities`, known as `reportSignInSignOutActivities`. Meeting activities have a separate path, `GET /report/meeting_activities`, named `reportMeetingactivitylogs`. Operation logs are reported by `GET /report/operationlogs` (`reportOperationLogs`), written without an underscore, and remote support by `GET /report/remote_support` (`Getremotesupportreport`). All four sit in the Reports tag of `meetings.md`, the Meetings endpoint inventory of the partner-built Zoom plugin in anthropics/knowledge-work-plugins.

```http
GET https://api.zoom.us/v2/report/activities
```